**When a short image question gets a wrong answer**

Asking Claude "How many marbles are in this image?" and nothing more might produce the wrong number. Bare questions like this one often give weak results with images sent through the Claude API. The remedy is a detailed, structured prompt, written with the methods a developer already uses for text requests: ordinary prompt engineering, applied to images.